**Giving history writes a single home**

A craft brewery's assistant has Claude start fermentation simulations that take minutes. The developer's Python code appends to `messages` in six different places, and nobody can predict where a simulation's output will land once it finally arrives.

Async tools on the Claude Messages API fit this job: a slow tool call gets a running result first, and its final output follows as a late result. Anthropic's Python tutorial loop for async tools sends every history update through two helpers. `add_response(content)` stores what Claude said, and `add_results(results)` stores tool results. Both follow the async tools rules for sending a late result.

```python
add_response(response.content)
add_results([*first_results, *late_results])
```

The brewery's developer writes these helpers by hand, because the SDK's tool runner doesn't support async tools and the loop calls the API itself. The chosen model must be one that supports async tools.